`result` is the attribute of Claude Code's `claude_code.retention_sweep` OpenTelemetry event (v2.1.227 or later) that tells you whether the retention cleanup sweep ran. A value of `"complete"` means it ran, and the event includes the sweep's counts. A value of `"skipped"` means Claude Code paused the sweep because it couldn't safely work out the retention period; such an event has no counts and adds `skip_reason`. You will see `skip_reason` only on events where `result` is `"skipped"`.